The Getty Images MCP server, an integration for searching and licensing visuals from within Claude, comes with an access condition. Its Claude marketplace listing states that an existing Premium Access subscription or Editorial Subscription permission is required in order to use it. For questions, the listing tells users to contact their Getty Images representative.